An administrator's organization already uses Anthropic's HIPAA-ready services under a Business Associate Agreement (BAA). A team lead asks her to switch a workflow to Claude Fable 5.2, and she is about to approve it on the assumption that the signed agreement extends to any newer model.

She should check the configuration first. Claude Fable 5.2 is a Covered Model, a Claude model that Anthropic has designated for additional safeguards because of its capabilities. For BAA customers, whether Covered Models can be accessed as Eligible Services depends on the configuration.

The Help Center article "Covered Models under Anthropic's BAA" (https://support.claude.com/en/articles/15455031) describes which configurations can access Covered Models as Eligible Services. She should compare her organization's setup with that article before approving the switch. The same check applies to the other Covered Models, such as Claude Fable 5.1 and Claude Fable 5.